# Following one review response from first read to expiry

Mara reviews Safety Cases for a workspace on Claude Platform that uses Enterprise Frontier Safeguards (EFS, in beta) with customer-owned storage, an Amazon S3 bucket in her company's AWS account. Each stage of her work depends on permissions in her own IAM policy. Nothing that the setup file from the Claude Console's **Connect storage** dialog created had to change to give her access.

**Reading.** Anthropic writes Transcripts under `transcripts/` and Safety Case files under `review-cases/`, `review-summaries/` and `review-notices/`. To open them, Mara has `s3:GetObject` under those four prefixes and `review-responses/`, plus `kms:Decrypt` on the bucket's key. To browse, she has `s3:ListBucket` on the bucket, limited to the same five prefixes by an `s3:prefix` condition. Her policy grants no S3 access to any other prefix.

**Looking back.** Opening an earlier version of a file takes two more actions, `s3:GetObjectVersion` and `s3:ListBucketVersions`, under the same prefix limits.

**Responding.** Her response goes under `review-responses/`, which takes `s3:PutObject` on `review-responses/*` and `kms:GenerateDataKey` on the key. She uploads it with the bucket's default encryption. Had she chosen another KMS key, Anthropic could not read the response.

**After the upload.** The `review-responses/` prefix is written by her team. No Anthropic role can write, change or delete a file there.

**Expiry.** The response doesn't stay forever. The setup file's lifecycle rules expire Transcripts, Safety Case files and responses alike, after the number of days set for each.